The self-service form at a solar-installation company has a repository box and a branch box, and its builder wonders what to send to Claude Enterprise when colleagues leave the branch blank. The Plugins API's `validate_repository` takes a JSON body with two fields:

```json
{
  "repository_url": "https://github.com/example-org/claude-plugins",
  "ref": null
}
```

`repository_url` is required and must be the `https://` URL of a public github.com repository. `ref` is optional and holds a branch name or a full 40-character commit SHA. Omitted or `null`, it defaults to the branch that a synchronization would read, usually the default branch. A blank box should map to one of those, since an empty `ref` string returns `400`.

The results page must tolerate a missing branch label. The report's `ref` repeats a named branch, but it is `null` for a commit SHA, for an archive, and when no branch was named and the default branch was read.